**Refreshing a suspended MCP webhook subscription**

A refresh, meaning a repeated `events/subscribe` call for an existing subscription, reactivates suspended webhook delivery in SEP-3415 (MCP Events Extension, 2026-10-05). When it succeeds, the subscription is set to `active: true` and the server resumes retrying pending events. If the client never refreshes, the subscription expires at its TTL. A no-expiry subscription lacks that backstop, so the server MAY drop it after sustained delivery failure and SHOULD attempt to send a `terminated` envelope when it does so.